# Worked Example: Recording a Skill Version on Google Cloud

A developer accesses Claude on Google Cloud (Anthropic managed) and wants a build script to log details about one version of a skill. The beta Skills API offers Get Skill Version for this lookup.

The script starts with the skill's identifier, the string that uniquely identifies the skill and fills the `skill_id` path parameter:

```bash
SKILL_ID=skill_01JAbcdefghijklmnopqrstuvw
```

The developer stores this value as plain text with no length check or pattern match, because skill IDs may change in format and length over time.

With `VERSION` set to the version of interest, the script sends the request. On Google Cloud the project and the workspace ID are both part of the URL, ahead of `/invoke` and the skills route. An access token printed by gcloud serves as the bearer credential:

```bash
curl https://claude.googleapis.com/v1/projects/$ANTHROPIC_GOOGLE_CLOUD_PROJECT/locations/global/workspaces/$ANTHROPIC_GOOGLE_CLOUD_WORKSPACE_ID/invoke/v1/skills/$SKILL_ID/versions/$VERSION \
    -H 'anthropic-version: 2026-10-21' \
    -H "Authorization: Bearer $(gcloud auth application-default print-access-token)"
```

The reply is a `BetaSkillVersion` object. With placeholder values, a 200 response has this shape:

```json
{
  "id": "id",
  "created_at": "2024-10-30T23:58:27.427722Z",
  "description": "description",
  "name": "name",
  "skill_id": "skill_01JAbcdefghijklmnopqrstuvw",
  "type": "skill_version"
}
```

From that body the script writes `id`, `name` and `description` to the build log, together with the `created_at` timestamp. As a final check it confirms that `type` reads `"skill_version"` and compares the returned `skill_id` with the value it placed in the URL.